**Avoiding skipped or doubled runs when the clocks change**

A scheduled job set between 1 and 3 AM local time can be skipped on spring-forward day, when its time doesn't exist, or fire twice on fall-back day, when its time occurs twice. Picking an hour outside that window, or using UTC, avoids both. This comes from the wall-clock cron used by Claude Managed Agents deployments, as described in the skill.md of the Sentry triage quickstart in `anthropics/claude-quickstarts`. Its example, `0 9 * * 1-5` in the `America/New_York` time zone, runs at 9:00 AM Eastern whether or not daylight saving time is in effect.